**Worked Example: One Code Change Through CodeRabbit**

CodeRabbit is a code review platform powered by Anthropic's Claude. This illustration follows a hypothetical change by a junior developer, using only the capabilities described in Anthropic's case study on CodeRabbit.

**During development.** The developer works on a complex change and receives a real-time review with contextual feedback. CodeRabbit uses Claude to detect errors and bugs early and to suggest improvements.

**Understanding the change.** A teammate who needs to review the work reads a clear summary of what was modified. An impact assessment helps the team grasp the architectural implications.

**Quality checks.** Linting, meaning automated checks for programming style and errors, is combined with security tools in unified quality assurance.

**Fixing a bug.** Suppose the review finds a bug. CodeRabbit's one-click fixes are meant to enable a rapid decision and faster resolution. On AI-powered fixes generally, CodeRabbit reports in the case study an implementation rate of 70%.

**Tracking the work.** If the team manages its work in a ticketing tool, CodeRabbit integrates with tools like Jira and Linear.

**Learning from the review.** The junior developer gets what the case study calls senior developer-level insights. It says these bridge knowledge gaps between junior and senior developers and make reviews more accessible and educational. Aravind Putrevu, Developer Relations Lead at CodeRabbit, said of Claude, without naming a model version: "Its contextual explanations accelerate developer learning while proactively identifying security vulnerabilities."

**Reporting.** The engineering manager turns to CodeRabbit's analytics dashboards and customizable reports, which the platform provides for data-driven engineering leadership.